**Can I just write `"skills": ["docx"]`? Plain strings seem simplest, but I haven't used Agent Skills before.**

Use an object for each skill. Agent Skills are packaged instructions and files that Claude loads when relevant, and a Claude Messages API request identifies one of Anthropic's pre-built skills with three fields. `"type": "anthropic"` marks it as an Anthropic skill, `skill_id` says which one (`pptx`, `xlsx`, `pdf` and `docx` are examples), and `"version": "latest"` sets the version. For Word documents in Python:

```python
container={"skills": [{"type": "anthropic", "skill_id": "docx", "version": "latest"}]}
```

The same request must also list `{"type": "code_execution_20260521", "name": "code_execution"}` in `tools`, since skills execute via code execution in the container.